Teams moving an existing OpenAI Agents SDK app onto the Claude Agent SDK need to know how their tools, guardrails, sessions, and handoffs carry over. One expense-approval agent serves as the running example for mapping all four of these primitives in a March 2026 recipe at platform.claude.com/cookbook. The Claude Cookbook lists that recipe under the title "Migrating from the OpenAI Agents SDK."